"Nothing was stored" is a safe conclusion about a single Claude Plugins API upload request in five cases. Four call for correcting the cause of the error, and they arrive as `400`, `401`, `403` or `413`. The fifth calls for a pause as long as `retry-after` says and then a resend, and it arrives as `429`. The conclusion does not extend to a whole SDK call to Create a plugin or Create a version, where a prior attempt within the call may have been saved.